While reviewing a colleague's pull request, an engineer notices that an administrator tool for Zoom Phone sends faxes and deletes voicemails yet requests only `phone:write:admin`. He had seen those APIs listed under `phone:write` and suspects a missing permission.

The Zoom plugin's classic scopes reference, in the anthropics/knowledge-work-plugins repository, settles the doubt: many user-level Zoom Phone APIs appear under both OAuth scopes. Examples include "Send fax", "Unassign a phone number", "Update a user's profile", "Assign calling plan to a user", "Delete a voicemail", "Delete a call recording" and "Add an extension's inbound block rule". The descriptions differ in reach. `phone:write` is "View and manage your phone information", and `phone:write:admin` is "View and manage all users' phone information". The fax and voicemail APIs in the pull request are therefore associated with the scope that the tool already requests.